Hana writes Python for a university library. She wants Claude to reach the library's catalog service, and she would like to build the connection herself from the ground up so that she understands both ends of it.

Her match on Claude Academy is Introduction to Model Context Protocol. The Model Context Protocol (MCP) connects Claude to external services, and this course teaches how to build MCP servers and MCP clients from scratch. It uses the Python SDK, which is the language Hana already works in. Along the way it covers the protocol's three core primitives: tools, resources, and prompts. The time commitment is about 1 hour, made up of 10 lessons and 1 quiz. It appears under "Start here" at academy.claude.com/products/platform.